**Q: Could an employee's email address end up in model-call headers from self-hosted Claude Managed Agents if we meter by person?**

Yes, it can reach your own model gateway. Writing `{ from: creator_subject }` as a value in `inference.headers` sends the single sign-on subject of the session's creator, and a subject can be an email address. Its companion, `{ from: creator_issuer }`, sends the `issuer_url` of the creator's identity provider. Sessions created with the server API key produce `server` and `cma` respectively.

The server leaves both headers off calls that go to an inference provider's own hostname. For calls that pass through your model gateway, have the gateway record what it needs and remove both headers before it forwards the call. Use the two values for metering only, and never to grant access.